**`stop_reason == "tool_use"` and the `tool_use` block (Claude API, Python)**

`response.stop_reason` equal to `"tool_use"` is the check that the Claude Cookbook's vision-with-tools recipe makes before reading extracted data. It then picks the first content block of type `tool_use`, defaulting to the last block, and reads `.name` for the tool name and `.input` for the values. An `else` branch covers a response in which no tool was called.

```python
if response.stop_reason == "tool_use":
    last_content_block = next(
        (b for b in response.content if b.type == "tool_use"), response.content[-1]
    )
    if last_content_block.type == "tool_use":
        tool_name = last_content_block.name
        tool_inputs = last_content_block.input
        print(f"=======Claude Wants To Call The {tool_name} Tool=======")
        print(tool_inputs)
else:
    print("No tool was called. This shouldn't happen!")
```